Pointing the commerce-agents morning digest at your own store, rather than at the mock merchant from the retail example, calls for a `MerchantAgent` built over your own `MerchantBackend`. Anthropic's scheduled-digest README identifies one function in `merchant-agent/managed-agents/scheduled-digest/run_morning_digest.py` as the place where that agent goes. The function to replace is named `build_demo_agent`.